**Keeping the vault credential demo meaningful**

A demonstration of vault credentials proves nothing if the agent gets its answers from the open web instead. According to the `CLAUDE.md` of the road trip planner (a Claude Managed Agents quickstart in anthropics/claude-quickstarts), that is what happens when web tools are switched on. Anyone editing the planner's agent must therefore leave two tools disabled: `web_search` and `web_fetch`.